**Questions and answers: what a customer's team can read in its own EFS bucket**

These answers apply when a platform's customer holds their own bucket for Enterprise Frontier Safeguards (EFS).

**Are the platform's prompts stored in the customer's bucket?**
Yes. Prompts and instructions that the platform puts into that customer's traffic are kept in the bucket in encrypted form, called Sealed Safety Data. The customer's team cannot read Sealed Safety Data.

**Which items are readable?**
Transcripts and Safety Cases. A Transcript is a readable copy of prompts and responses. These items show part of the platform's prompt and instruction text.

**Does every request produce a Transcript in the bucket?**
No. A Transcript arrives only for a request that leads to a Safety Case. Other requests deliver no Transcript to the customer's bucket.

**What appears in a Transcript?**
Claude's responses, tool calls along with their results, and user messages. Text that the platform added to them is shown too, so an instruction the platform appends to a user message is readable by the customer's team.

**What is omitted?**
On Claude Platform, four things stay out of Transcripts: the platform's system prompt, its tool definitions, its MCP server definitions and its output schemas.